**Why a paid Console organization may still lack fast speed**

Purchasing credits does not settle every condition for running Claude Code in fast mode through the Claude Console. With Opus 5 (research preview), fast mode requests hit the fast mode rate limit and fall back to standard speed until the organization has provisioned fast mode access. With Opus 5.5 or Fable 5.2, the additional factor to check is the organization's usage tier, on which fast mode for those two models depends.